**Peer review: a draft runbook for enabling Enterprise Frontier Safeguards**

A platform engineer submitted this runbook for turning on Enterprise Frontier Safeguards (EFS, in beta) for a workspace on Claude Platform on AWS.

```text
1. Create a KMS key in any region and register it.
2. Create the workspace.
3. Data retention page: select the EFS card, click Save.
4. Select our bucket under Sealed Safety Data storage.
5. Attach the key; detach it later if it causes trouble.
6. Move production traffic right away.
```

**Steps 1 and 2 are reversed.** The sample key policy needs the workspace's compartment ID, so the workspace has to exist first. The customer-managed key belongs in AWS KMS in the workspace's region, and it gets registered with Anthropic under **Encryption keys**.

**Step 3 saves too early.** After switching from **Organization** to the workspace, select the card, the storage and the optional key without leaving the page. Save once, at the end.

**Step 4 is half done.** Also pick the bucket under **Safety Case and Transcript storage**. EFS requires it even when the Claude Console labels the setting optional, and an empty setting might fail the save or leave Anthropic Human Review on.

**Step 5 assumes an undo that doesn't exist.** Selecting a registered key under **Encryption key** is permanent and turns off some features.

**Step 6 skips the waiting period.** Sealed Safety Data (prompts, responses and model reasoning, encrypted in Anthropic's format) might reach Anthropic-managed storage until the bucket selection takes effect. That holds for a new workspace, and for an organization with a Legacy Zero Data Retention arrangement. Send only test requests with no sensitive data until 10 minutes after the first new object appears under `slab/` or `safeguards-data/slab/` in the bucket.